Weeks ago, the operations lead at a small freight-tracking startup submitted an application to Anthropic's program for early-stage founders, and it was still under review when he last checked. His cofounder wants to know what became of it.

The program, Claude Startups, filled its current cohort. Because no space remained, Anthropic did not move forward with applications that were still in review. Anthropic says it has emailed everyone affected, so his inbox is the place to look for the notice. The reason Anthropic gave was the lack of room for more members in this cohort, and it encourages these applicants to apply when applications open for the next one. Subscribing to the Claude Startup newsletter is how he can hear when that happens.